**No opt-out for the writing-speed note**

The writing-speed note is a brief addition that the Claude API makes to the system prompt, telling Claude Sonnet 5.6 roughly how fast it writes. Developers can't avoid it. No request parameter disables the note, and omitting the system prompt doesn't prevent it from reaching the model. One visible consequence is that Claude Sonnet 5.6 might talk about its speed or repeat the note in a response.